**Two test slices, both zero breaks. One replays thinking on most turns, the other on a handful. Same verdict?**

No. Only the first zero counts. Preserved thinking, on Claude models such as Claude Fable 5.2, has the Claude API verify each replayed `thinking` block against the system prompt, tools and messages that preceded it; in `drop_block` mode a mismatch drops the block. On a slice of captured conversations that replays thinking on most turns, zero breaks is the result you want. On any other slice, a zero is a broken measurement, since the check barely ran. Rebuild the second slice on the target model with conversations that hold thinking, then measure again.